**Some batch requests come back `errored`, others succeed**

A message batch may show `errored` results for every request that references an image or PDF by `url`, while requests with base64 data or a Files API `file_id` complete normally. That pattern appears when an organization admin has switched off **Allow images and PDFs by URL** in the Claude Console, a control found on the Claude API, Claude Platform on AWS, and Claude Models on Google Cloud (Anthropic managed). Sent directly to the Messages API, the same request would fail with the error code `organization_media_urls_disabled`.